**The advisor length request and executor call frequency**

The length request, a user-message line such as "(Advisor: please keep your guidance under 80 words...)", does more than shorten advice in the beta advisor tool (`advisor_20260301`) of the Claude API. In Anthropic's testing the executor model also consulted the advisor model more often once the line was present. Total cost still fell, since each consult was shorter. For the strongest cost-versus-quality tradeoff, combine the line with system-prompt timing guidance on when to call the advisor: the suggested coding-task prompt, or the alternative block for Claude Haiku 4.5 coding workloads.